# A mentoring conversation: tidying a Claude Sonnet 5 support agent

Two engineers are going through an agent on the Claude API that recently moved from Claude Sonnet 4.6 to Claude Sonnet 5.

**Junior:** We kept the old system prompt. Is it worth revisiting?

**Senior:** Yes, for cost. Anthropic audited prompts for exactly this migration on 44 support tickets in August 2026, removing patterns left over from the older model. Cost per ticket fell 14%. Accuracy held steady, and the differences were within noise, so promise nobody a quality jump.

**Junior:** Our prompt says "verify twice."

**Senior:** The per-pattern numbers I have are for Claude Opus 5. There, dropping "verify twice" cut the cost per ticket by a third, and dropping "be maximally thorough" came close to that. Test the deletion on our model.

**Junior:** Customers also ask for totals over a sales spreadsheet. I paste the CSV into the prompt.

**Senior:** Anthropic tried that with 25 aggregate questions over 1,862 rows, graded by exact match. Claude Sonnet 5 got 6, 7, and 7 right across three runs, a mean of 26.7%. Those runs had thinking disabled, output capped at 4,000 tokens, and no prompt caching. The alternative in that test uploads the CSV through the Files API and gives the model the `code_execution_20260120` tool.

**Junior:** Last item: people attach animated GIFs of bugs. Should I convert them to PNG to save tokens?

**Senior:** It saves nothing. The API uses only a GIF's first frame, and a PNG of that frame counts as the same number of input tokens. Remember that Claude never sees the later frames.